`requires the native binary` is a message the Claude apps gateway prints when it exits at boot. The gateway is the service that developers sign in to from Claude Code through their organization's identity provider. This message means the process is running under Node instead of the native binary. The remedy is to install Claude Code with one of the standalone install methods.